**File URLs and summarized history under preserved thinking**

On Claude models with preserved thinking, such as Claude Opus 5.6 and Claude Sonnet 5.6, the Claude API runs a prefix check: a change to the system prompt, the tools or an earlier message can invalidate the thinking that came after it, and the request can then get a 400 error. Two tasks in long conversations raise the question of what counts as a change.

The first is keeping file links alive. For a file sent by URL, the API compares the bytes it fetched, and the text of the URL doesn't matter. An application that serves a report through a signed URL can swap in a newly signed link once the old one expires, as long as it points to the same file. The same rule makes unstable content risky. When whatever sits behind a URL might be replaced during the conversation, send the file as a `file_id` or as base64, and do so from the very first request.

The second task is shrinking the history. An application that writes its own summary of older turns, or simply cuts them, usually keeps some recent turns. The thinking in those kept turns fails the prefix check, since the messages it originally followed no longer exist in the request. There are two ways forward: strip the thinking out of the kept turns, or send `"drop_block"`, which uses the `thinking.block_binding` setting and the `thinking-binding-controls-2026-08-01` beta header. Without its thinking, a kept turn is still read by Claude.